The choice of tool for a responsive layout task depends on whether the code already exists. Someone who wants a quick prototype, boilerplate HTML and CSS, or practice with responsive patterns, all without setup, is pointed to Claude.ai. Someone refactoring an existing codebase is pointed to Claude Code, which scans stylesheets and makes targeted fixes in the files themselves. This split is Anthropic's recommendation, given in its article "Build responsive web layouts" of October 10, 2025.